**Q: We have a file store, a task tracker and a CRM connected. How does the enterprise-search `search` skill query those three?**

Each one gets its own sub-query, a search written in that tool's native syntax. For cloud storage, the `search` skill in Anthropic's enterprise-search plugin tells Claude to translate the request into file query syntax (name contains, full text contains, modified date, file type) and to consider both file names and content. For a project tracker, Claude uses the available task search or typeahead tools and maps the request to task text search, assignee filters, date filters and project filters. For a CRM, it uses the available CRM query tools and searches across Account, Contact, Opportunity and other relevant objects.